A property management company's staff attach leases and building photos when working with Claude. The developer planning a screening service drafts one rule for text and another that runs image analysis, and wants to know whether both are possible.

In Inference hooks, the Claude Enterprise feature that asks an organization's AI security server (its HTTPS verdict service) to allow or deny requests, the data arrives in frames. In prompt and tool call frames, the server can see message text, tool calls and their results, and text extracted from attachments. These frames never hold system prompts, raw file bytes or raw image bytes.

The text rule therefore has material to work with, including text extracted from an attached lease. The image analysis has no image data in these frames, and a rule that inspects the system prompt would find nothing there either.